**Discovering models before a long generation in C#**

A C# application built on the official Anthropic SDK doesn't need a hard-coded catalogue of Claude models. The Models API, reached through `client.Models`, reports which models are available. Calling `List()` returns a page object, and `Paginate()` on that page yields every result as an async sequence, so one `await foreach` loop covers the whole list.

```csharp
var page = await client.Models.List();
await foreach (var m in page.Paginate()) { Console.WriteLine(m.ID); }
```

When the ID is already known, listing is unnecessary. `Retrieve` takes the ID string and fetches that one model:

```csharp
var one = await client.Models.Retrieve("claude-opus-5-6");
```

The two calls answer different questions. A settings screen that offers a choice of models would enumerate them with `List()` and `Paginate()`. A service configured with a single ID would look up just that entry with `Retrieve`.

Suppose the chosen model is then asked to write a very long document. Output of up to 128k tokens is requested by putting `MaxTokens = 128000` on a `client.Messages` call and sending it through the streaming path. Claude 4+ models produce 128k output natively. That means the request stays on the ordinary `client.Messages` endpoint with the types from `Anthropic.Models.Messages`. Neither an `output-128k-*` beta header nor the beta namespace (`client.Beta.Messages`) is required for this length on Claude 4+ models.